A regional bank is opening two branches and closing one, and Helen, who runs its internal tooling, wants a script that adds, inspects, edits, removes and lists those locations in Zoom Phone. She needs the permission for each step.

Zoom Phone calls these locations sites. The Zoom plugin in Anthropic's knowledge-work-plugins repository lists the granular OAuth scope, meaning the per-endpoint permission string, for each site operation in `skills/oauth/references/granular-scopes.md`. Creating a phone site uses `phone:write:site`, getting site details uses `phone:read:site`, updating details uses `phone:update:site`, deleting a site uses `phone:delete:site`, and listing sites uses `phone:read:list_sites`.

Each one carries an `:admin` or `:master` suffix. Listing has its own scope, separate from reading a single site. With the `:admin` versions, Helen's list is:

```
phone:write:site:admin
phone:read:site:admin
phone:update:site:admin
phone:delete:site:admin
phone:read:list_sites:admin
```